**ZDR arrangements and `claude-opus-5-6`**

ZDR stands for zero data retention, an arrangement that an organization may have in place. On Claude Models on Google Cloud (Anthropic managed), an organization with such an arrangement should check that it applies to Claude Opus 5.6 before calling that model, whose ID is `claude-opus-5-6`. The check belongs ahead of running any example that names this model, including a short Python test with the beta `AnthropicGoogleCloud` client.